A graduate student who builds language tools for a museum wants to plan a two-year project. Before she commits, she would like to hear from the people who build the models about what is possible now and what is coming.

The Research topic area at Code with Claude Tokyo addressed that question. Code with Claude is Anthropic's series of developer events, and the Tokyo event was scheduled for 10 June 2026. Its event page listed three topic areas: Research, Claude Platform and Claude Code. The Research area covers what today's models can do and where they are headed, presented by the Anthropic researchers and engineers building them. The other two areas focus on building agents on the Claude Platform and on running Claude Code at scale, so Research was the one closest to her planning question.